**A boundary that could catch the neighbors**

Mei runs the cloud team at a travel agency. Claude calls Google Cloud as an account that shares a project with the booking system's automation. She wants to confine Claude to the company's projects without confining everything else there.

For a Claude Tag Google Cloud identity connection with a service account, a Principal Access Boundary policy (a list of the organization, folders, or projects an identity may reach) is bound to the principal set of the service account's project. That project must also be listed in the policy, because Google's list of blocked permissions covers permissions on service accounts.

The catch is the size of the set: it holds all service accounts, workload identity pools, and Google Cloud agent identities in the project. Mei can use a dedicated project for Claude's service account, or add a binding condition on `principal.type` or `principal.subject`.